**Code review: URL helpers for Claude Managed Agents memory history**

The patch adds Python helpers that build paths for an admin tool. The tool inspects memory versions, the immutable snapshots that a Managed Agents memory store records for each change to a memory.

```python
def versions_path(store_id, memory_id):
    return f"/v1/memory_stores/{store_id}/memories/{memory_id}/memory_versions"

OPERATIONS = ["created", "modified"]
```

**Comment 1: wrong parent.** Versions sit directly under the store, with no memory segment in between. One memory's history is selected with the `memory_id` filter.

**Comment 2: a value is missing.** `operation` has a third value, `deleted`. With the current list, the tool's dropdown cannot select removals, though ListMemoryVersions accepts `operation` as a filter for any one of the three.

Suggested replacement:

```python
def versions_path(store_id):
    return f"/v1/memory_stores/{store_id}/memory_versions"

def version_path(store_id, version_id):
    return f"{versions_path(store_id)}/{version_id}"

def redact_path(store_id, version_id):
    return f"{version_path(store_id, version_id)}/redact"

OPERATIONS = ["created", "modified", "deleted"]
```

**Comment 3: expose the other filters.** The "who changed this?" screen can pass `session_id` or `api_key_id`, and the date pickers map to `created_at_gte` and `created_at_lte`. The planned client-side sort is unnecessary for a most-recent-first view, since the list already arrives newest-first.

**Comment 4: the detail pane.** Use a `GET` on `version_path` (GetMemoryVersion), which adds the full `content` to the list fields.

**Comment 5: redacted rows.** A `POST` to `redact_path` (RedactMemoryVersion) empties `content`, `content_sha256`, `content_size_bytes` and `path`. The pane must render without them, using the actor and timestamps that remain.

All of these requests need the beta header `agent-memory-2026-07-22`, without `managed-agents-2026-04-01`; sending both yields a 400.